During sprint planning for a new board-game rules explainer, a PHP team files "try a backup model when Claude says no" under later improvements. The app will run on Claude Fable 5.2.

The ticket belongs in the first version. For newly written `claude-fable-5-2` code, the recommended default is to opt in to server-side refusal fallbacks, a beta Claude API feature that names a model to fall back to after a refusal. Without the opt-in, a refused request simply stops.

Opting in means sending the `fallbacks` parameter on the beta messages call, together with the beta header `server-side-fallback-2026-07-01`. In the Anthropic PHP SDK, the fallback model is `claude-opus-4-8` and the call looks like this:

```php
$message = $client->beta->messages->create(
    model: 'claude-fable-5-2',
    maxTokens: 16000,
    messages: [['role' => 'user', 'content' => 'Explain how castling works.']],
    fallbacks: [['model' => 'claude-opus-4-8']],
    betas: ['server-side-fallback-2026-07-01'],
);
```